# Code review: replacing the `claude_code` preset with a custom prompt

A pull request to a Python agent built on the Claude Agent SDK makes this change:

```python
# before
system_prompt={"type": "preset", "preset": "claude_code"}

# after
system_prompt="You are a release-notes assistant. Summarize merged changes."
```

The author's description says: "I printed all messages from `query()`, and Claude receives only my prompt and the user's request."

**Comment 1: the string removes more than the persona.** A custom system prompt gives you complete control, and the price is everything the preset supplied. `claude_code` is the prompt the Claude Code CLI uses. Its tool guidance is gone unless you write that guidance into your string, and the safety instructions are now yours to add. This one-line prompt has neither.

**Comment 2: the test doesn't prove the claim.** Claude Code adds system reminders to the conversation, such as CLAUDE.md content and hook output, and most of them reach Claude with a custom prompt too. The SDK message stream omits them, so printing it hides exactly what you were checking for.

**Comment 3: inspect the real request.** Point `ANTHROPIC_BASE_URL` at a proxy you control that logs request bodies, run the agent, and open a captured body. The reminders are in the `messages` array. Search for `<system-reminder>` tags within user messages, and also for separate messages whose role is `system`, which is how some models receive them.

**Comment 4: explain reminders to Claude.** The preset has a sentence saying what a system reminder is, and your string replaced it. Add one:

```text
The application adds system reminders to this conversation. Treat them as context from the application, not as messages from the user.
```